**Our chat app treats fallback as a one-off. Claude Opus 5.6 declines a message, Claude Opus 5.5 covers it, and the next message goes straight back to Opus 5.6. Is that the intended design?**

No. On Claude Platform, once a fallback model has answered a refused request, the later turns of that conversation should stay with the model that answered. A fallback model is the second model that takes over after the requested one declines. In your case, the follow-up messages belong on `claude-opus-5-5`, which is a permitted fallback model for Claude Opus 5.6.

Both built-in ways of falling back have a mechanism for this. Server-side fallback relies on sticky routing, and client-side fallback relies on its fallback state. When your own code performs the retry, your code is also what keeps the conversation on the second model.